**`client.messages.create` with the PowerPoint Agent Skill**

`client.messages.create` in the Claude Python SDK can generate a PowerPoint presentation when the request includes Anthropic's `pptx` Agent Skill, a pre-built capability for creating and editing presentations. The call below uses `claude-opus-5-6`, sets `max_tokens` to 16000, lists the Skill in `container`, and enables the required code execution tool. It assumes `client` is already set up.

```python
response = client.messages.create(
    model="claude-opus-5-6",
    max_tokens=16000,
    container={
        "skills": [{"type": "anthropic", "skill_id": "pptx", "version": "latest"}]
    },
    messages=[
        {
            "role": "user",
            "content": "Create a presentation about renewable energy with 5 slides",
        }
    ],
    tools=[{"type": "code_execution_20260521", "name": "code_execution"}],
)
```